**Worked example: one night's Plugins API inventory run**

A Claude Enterprise organization's job requests `GET /v1/organizations/plugins?limit=100` and follows pages until `next_page` comes back `null`. For every plugin it reads `content_scan` (the scan result) and `reach` (how far the version reaches on members' machines and beyond). Four cases stand out.

**Plugin A** has the same `updated_at` as yesterday, yet `content_scan.assessment` now reads `fail`. A scan-only change does not move that timestamp. The job flags A, since its tests are an assessment of `warn`, `fail`, or `unknown`, a status of `errored` (which has no assessment), or a `reach` of `remote`. It keeps `warn` because a failed scan allowed in claude.ai can appear that way.

**Plugin B** shows a new `latest_version_id` that differs from `served_version_id`. A waiting version, stored but not yet served, need not move `updated_at` until it is served, so the comparison with last night's ID caught it. B's `reach` and `content_scan` cover only the served version, so the job lists B's versions. It also notes that the stored `reach` may understate an older version.

**Plugin C** is missing. Git synchronization or an account deletion can remove a plugin without any event.

**Plugin D** is `remote` but was reviewed last week. Version files are immutable and its `content_scan` is unchanged, so the download is skipped.

For A, the job fetches `GET /v1/organizations/plugins/{plugin_id}/versions/{served_version_id}/content`. B's unserved version also meets a flag test, so the job repeats the call with that version's ID in place of `{served_version_id}`.